Writing a spec, pulling research together, running a competitive analysis and keeping a roadmap honest are four jobs for which Claude Cowork offers ready-made skills. They come bundled in the Product Management plugin. A product manager who adds it gets `/write-spec` and other spec-writing skills as a starting point. Access can depend on the organization, since a user whose admin manages plugins might not have this one yet.